**Q: Minimum fields for an MCP event?**

Four. An `EventOccurrence`, the delivered-event object of the MCP Events extension (SEP-3415, Final, created 2026-10-05), requires `eventId` (string), `name` (the event type name), `timestamp` (an ISO 8601 string for when the event occurred) and `data` (an object that conforms to the event type's `payloadSchema`):

```json
{
  "eventId": "evt_001",
  "name": "email.received",
  "timestamp": "2026-02-19T15:30:00Z",
  "data": {
    "messageId": "msg_xyz",
    "from": "dsp@anthropic.com",
    "subject": "MCP spec review",
    "receivedAt": "2026-02-19T15:29:58Z"
  }
}
```

An optional `_meta` object is reserved for protocol and extension metadata, consistent with `_meta` on other MCP types, and `payloadSchema` does not govern it. There is also an optional `cursor` field, used only in push and webhook delivery.